**The login server complains about a scope nobody typed**

Bartholomew connects a shipping broker's desktops to an LLM gateway using access tokens. His authorization server rejects each login because of an unknown scope, `offline_access`, although he never entered it.

Claude Desktop on third-party (3P) added it. In the `inferenceGatewayOidc` object, `appendOfflineAccess` defaults to `true`, and in access-token mode it adds `offline_access` to the scopes so that the identity provider returns a refresh token for silent refresh. It should be turned off only if the authorization server rejects `offline_access` as an unknown scope, which is Bartholomew's case. He then adds the server's own refresh-token scope to `scopes`:

```
bearerTokenType: "access_token"
appendOfflineAccess: false
scopes: "<gateway API scope> <server's refresh-token scope>"
```

`inferenceGatewayOidc` is deprecated in favor of `inferenceIdpOidc`; it keeps working, and no end date has been set.